**Q: I've administered our Claude Team organization for a while, and we keep Skills switched off. I assumed that setting leaves plugins in the desktop app alone. Is that so?**

Not anymore. According to the claude.com changelog entry that announced Claude's Plugins page, an organization with Skills turned off now has plugins blocked in the Claude desktop app too, and the block includes Cowork and the Code tab. The rule covers both Team and Enterprise plans. To keep plugins working, an owner of the organization turns on Skills in Organization settings. If you aren't an owner yourself, ask one to make the change; the changelog points to a Help Center article for the steps.